A hotel group has a Java booking backend, a PHP guest portal, and a Ruby concierge bot, all calling Claude. After setting up automatic retries for declined requests in the Java service, a developer copies the setup to the other two and finds that the syntax doesn't carry over.

The retries come from the beta refusal fallback middleware in the Claude SDKs, and the piece being copied is its fallback state object. The three languages handle it as follows:

- **Java:** create it with `BetaFallbackState.create()` and attach it with `RequestOptions.builder().fallbackState(state)`.
- **PHP:** create it with `new BetaFallbackState()`, then use either the `fallbackState` request option or the constructor's `state`.
- **Ruby:** create it with `Anthropic::BetaFallbackState.new` and pass `request_options: {fallback_state: state}`.

Ruby spells the option in snake case, `fallback_state`, while Java and PHP use `fallbackState`. Of these three, PHP also accepts the state through a constructor.